Kwame leads a customer support team. He wants a summary prepared every Monday morning without anyone remembering to start it, and he wants another task to begin whenever something changes in one of the apps his team uses. He would also like the team to reach these helpers where they already talk to each other.

Gumloop, an AI agent platform listed on the Claude Marketplace, covers both requests under the heading "Always on and proactive". According to the listing, agents run in the cloud and can start in two ways: on a schedule, or when something happens in a user's apps. Kwame's Monday summary fits the scheduled option, and his second task fits the event option. The listing also says agents can be brought into team chats and channels, which places them in the conversations his support staff already use.